# Architecture review minutes: three requests for more `cache_control` markers

Three teams building on the Claude API asked whether extra `cache_control` breakpoints (the markers that end a cacheable prompt prefix) would raise their cache hits. The review applied one ordering principle: structural decisions are fixed first, because a frozen system prompt, an unchanging tool list and model, and forks that reuse the parent's exact prefix matter more than marker placement.

**Item 1: one-off document tagger.** Each request opens with a different document, so the first 1K tokens never repeat.
*Decision:* remove `cache_control`. Without a reusable prefix, the marker buys a cache write at a premium that no later request reads.

**Item 2: travel planner with "browse" and "book" modes.** The service sends a different tool set in each mode.
*Decision:* markers cannot help, since tools render at position 0 and a swap invalidates the entire cache. The team will send one fixed tool set, sorted by name for deterministic serialization, and choose between two ways to signal the mode: stating it in message content, or giving Claude a tool that records the transition.

**Item 3: compaction job for a long-running agent.** The job makes a separate API call with a shortened system prompt and no tools.
*Decision:* rebuild the call. Any difference in `system`, `tools` or `model` means that the fork misses the parent's cache entirely. The job will copy all three verbatim and append its compaction instruction at the end. The team's summarization and sub-agent calls get the same treatment.

**Action.** Items 2 and 3 return for a breakpoint review after the structural changes ship.